Meera tests a delivery company's backend and keeps dozens of saved API calls in Bruno. Most of her day already goes by in conversation with Claude, and she is tired of switching windows each time she wants to check what one of those saved calls sends or fire it off again.

Bruno, a plugin listed in the Claude marketplace, is built for this. According to its listing, it lets a user discover, inspect, edit, and run Bruno API collections from Claude. A collection here is the set of saved requests she has organized in Bruno. With the plugin, Meera can find a collection, look at a request inside it, change that request, and run it without leaving Claude. To get started, she opens the Bruno page at claude.com/marketplace/plugins/bruno and chooses "Add to Claude."